**Q: Claude for Outlook can't send anything on its own, so nothing ever goes out without my click?**

That is true of the add-in itself but not of every connector. The Claude for Outlook add-in never sends mail or invites. Every draft lands unsent for your review, and the add-in is not recommended for unattended sending.

Connectors, such as Microsoft 365, are separate from the add-in's own access, and some of them can send. Claude asks before each connector action until you select the "Always allow" button for that connector. After that, Claude can send through it without asking. Certain actions still ask every time, such as sending mail through the Microsoft 365 connector.